Following a single security flaw from the initial scan to a draft fix is one exercise in an Anthropic workshop on AI for defense. The tool is the Claude Security plugin, shown through a guided browser simulation. Attendees read the checked findings from the plugin and look over a proposed fix that is approved by a person. The exercise is named "Find and fix," within "Cyber at the Frontier, Level 1."